Several engineers at a logistics company talk to the same agent-owned Claude session, and a developer building a review console wants each prompt labeled with its author. Her first attempt guesses from names mentioned in the text. The Compliance API, whose session endpoints serve Claude Enterprise organizations, provides a field for this in transcripts from `/v1/compliance/apps/sessions/remote/{session_id}/messages`.

On agent-owned remote sessions, `sent_by_user_id` records the user who sent a given user message, provided the message can be attributed to one. The field is `null` otherwise, and that includes every assistant message. Her console can read `sent_by_user_id` on messages whose `role` is `user`, show the ID when it is present, and show an unattributed label when it is `null`. It should not treat a `null` value as a malformed response.